**Does the Zoom plugin's Electron setup guide give me a script I can run to install everything?**

No. The Setup Guide for the Zoom Meeting SDK on Electron says that it "focuses on integration structure, not one-click install scripts." It belongs to the meeting-sdk skill of the partner-built Zoom plugin in Anthropic's knowledge-work-plugins GitHub repository, at `partner-built/zoom-plugin/skills/meeting-sdk/electron/examples/setup-guide.md`. The Zoom plugin is a Claude plugin for planning, building and debugging Zoom integrations. In place of an installer, the guide describes how the parts of the integration fit together. It lists three prerequisites, a five-step minimal setup checklist, and a security baseline of three rules. You carry out the installation and wiring yourself, using that structure as the outline.